**A context estimate that misses after a model swap**

An engineer calculates how much of the context window a long Claude API conversation will occupy, then switches to another Claude model and finds that the old assumptions need rechecking. Two platform behaviors are relevant. The model's reasoning content takes up room in the window under set rules, and each model has its own behavior for which previous blocks of that content it keeps. The content in both cases is thinking, and the previous blocks are earlier thinking blocks, whose retention differs by model.